How long before an unfinished background task times out on Claude's side? The maker of a desktop photo tagging app wanted to know, because users often quit while thousands of pictures were still being labeled and reopened the chat days later.

With async tool calls on the Claude API, where a call reports `running` and its outcome follows later, no such deadline exists: the API never requires a call to end. The trouble appears on reopening. The saved conversation is sent again, the tagging call's latest result still reads `running`, and Claude might wait for a result that will never come.

When work stops because the user canceled or the process shut down, the app has two options. If it can still deliver the real tagging outcome, it sends that. If it can't, it closes the call with a `failed` result.